The clinical-trial-protocol skill in Anthropic's anthropics/healthcare GitHub repository is designed to pick up an interrupted run. Restarting the skill makes it resume automatically from the last completed step. It keeps its working data in waypoints, which are JSON and markdown files in the `waypoints/` directory. If `waypoints/intervention_metadata.json` exists, the welcome message includes these lines:

```
✓ Found existing protocol in progress: [Intervention Name]
  Type: [Device/Drug]
  Completed: [List of completed steps]
  Next: [Next step to execute]
```